Two backend teams at a logistics firm, one writing Go and one writing PHP, both want Claude to call their internal functions. The Go lead wants to avoid writing the back-and-forth code, while the PHP lead has a working loop and prefers to keep it. Both choices are supported. The tool runner ships in beta across the Claude SDKs, namely TypeScript, Python, Ruby, C#, Go, Java and PHP. You define each tool once, and the runner handles the entire loop of tool calls and tool results internally, which suits the Go team. Using it is optional. The PHP team can keep running the loop itself: send the request, and whenever the response has `stop_reason: "tool_use"`, execute the requested function and send its output back as a `tool_result` block in a user message, repeating until Claude gives a final answer.